The frontend-design skill in anthropics/claude-plugins-official lists five traits of AI-generated design: a cream, serif and terracotta look, near-black with one bright accent, a broadsheet layout, the SaaS-card kit of identical rounded cards, and template chrome such as ALL-CAPS labels above headings. It says all are legitimate for some briefs but are defaults rather than choices. Where a brief pins down a visual direction, the skill says to follow it exactly, even if it asks for one of these looks. Where the brief leaves an axis free, that freedom should not be spent on one of these defaults.